Before a review meeting, a quality lead at a regulated software firm has a compliance question whose answer is spread over several systems his teams use. He would like to ask it once, in an AI tool, instead of opening each system and piecing the answer together by hand.

Ketryx MCP, listed in the Claude marketplace on claude.com, is described as addressing this. According to its listing, it "gives your AI tools direct access to your unified compliance data." The stated result is that a user can ask a compliance question and get instant, auditable answers across the entire toolchain, meaning the set of tools the organization works in. For the quality lead, the path is to add Ketryx through the listing's "Add to Claude" link and then put his question to the AI tool. The promise of instant, auditable answers is the listing's own claim.